Every slow call must come to an end, and the Claude Messages API measures no timeout for async tools, whose work runs in your application after a `"running"` result. Give the work its own time limit. Also make it quit on the application's signal, along with any child processes that it started, such as those of a test run. In Python, the signal can be a `threading.Event` that the work checks and the application sets:

```python
stop = threading.Event()
stop.set()  # the application signals the stop
```